**Q: Where do I set the turn and spend limits for the Claude Cookbook's scheduled repository reviewer? Planning to copy the numbers from the notebook cells.**

Don't copy those. The values for `max_turns` (the cap on the agent loop) and `max_budget_usd` (the cap on spend) in the notebook's cells are sized for the three-file sample repository, with headroom above what the recorded sample runs cost. For scheduled use, both bounds live at the top of `scheduled_review.py`, the Python script built on the Claude Agent SDK, and its defaults already leave headroom for a real repository. Start from the script's defaults and edit them there if your repository needs different ceilings.